**The judge model in the Claude Cookbook RAG evaluation**

The judge model in the end-to-end evaluation of the Claude Cookbook guide to retrieval augmented generation (July 2, 2024) compares each Generated Answer, which the pipeline produced, with the reference Correct Answer for that question. Claude 3.5 Sonnet filled this role in the recorded run. Its reply is XML: a `<content>` element wrapping an `<explanation>` of the reasoning and an `<is_correct>` element holding either `true` or `false`.

```xml
<content>
<explanation>The Generated Answer is correct. ...</explanation>
<is_correct>true</is_correct>
</content>
```